**Answering a tool call before the result is ready**

A developer may want to respond to Claude's call to a developer-defined tool right away and supply the real output afterward. The Messages API supports this with Claude Opus 4.8 and newer models through a two-part reply. First the app returns a tool result that says the tool is still in progress. Later, in a separate message, it delivers the final result. This pattern is what Anthropic calls async tools, and it is unavailable in batch requests and to some organizations and platforms. The interim tool result is marked like this:

```
"status": "running"
```